**We log raw MCP traffic for debugging. I assumed that since SEP-1319 introduced `CallToolRequestParams`, requests now carry a new wrapper object on the wire. What should our parser look for?**

There is no new wrapper to look for. SEP-1319, the Model Context Protocol proposal created on 2025-08-08, does not alter the on-the-wire JSON format of protocol messages. `CallToolRequestParams` is the name of a schema in the specification, and the `CallToolRequest` definition refers to it in place of an inline structure. A `tools/call` request still has `method` set to `"tools/call"` and a `params` object holding `name` and the optional `arguments`.

That statement covers this proposal only. SEP-1319 has Final status and does not reflect protocol changes made after finalization, so consult the current MCP specification and changelog for those.